Oskar supports an insurance application that still runs on Java 8 with an ordinary classpath. He has held the Anthropic Java SDK at 2.62.0 because the next release carries a breaking-change warning, and he fears it will force a newer Java.

He can upgrade. Version 2.63.0 of the Anthropic Java SDK, released on 2026-09-15, did list a breaking change, but nothing changes for apps that use the SDK on the classpath, including on Java 8.

In that release the SDK began publishing its jars as JPMS (Java Platform Module System) modules, using a multi-release `module-info`, and it added module descriptors to the platform backend modules. The assurance that nothing changes covers classpath use only. A team at Oskar's company that loads the SDK as modules should test its build when it moves to 2.63.0.